**Connecting Claude Desktop to GitHub as a managed MCP server**

Organizations that want a managed GitHub connector in Claude Desktop need the client ID of their own GitHub OAuth app, and the device flow must be enabled. Targeting a GitHub Enterprise Server instance is done with `host`. Selecting the toolsets that load is the job of `toolsets`, and limiting the connector to read tools is done with `readOnly`. All of this belongs to an entry in `managedMcpServers` whose `server` value is `github`, the built-in option introduced in v1.25927.0 on 2026-08-04.